Admin API keys, which let programs manage and report on a Claude organization, come in two kinds, and each kind has its own address for deletion after a replacement:

- Console Admin API key (Claude Console organization): https://platform.claude.com/keys/admin-keys
- Enterprise Admin API key (Claude Enterprise organization): https://claude.ai/admin-settings/api-access

Open the matching address after your program runs successfully on the new key, and delete the old one there.